The Claude Code `/feedback` command does not send its report to Anthropic when you use a third-party provider such as Amazon Bedrock or Google Cloud's Agent Platform, or when no Anthropic credentials are configured. It writes the report to a local archive under `~/.claude/feedback-bundles/`, after redacting known API key and token patterns. Nothing leaves your machine until you send that file to your Anthropic account representative or attach it to a support request.